While a firmware build runs in the background, an embedded-systems coding agent on `claude-opus-5-6` returns a call that the developer's dispatcher has no handler for. She had assumed that the Claude Messages API would pause for two minutes by itself.

The call is to the wait tool (`wait_20261101`), which she declared for async tools, the feature that lets a slow call be answered with `status: "running"` and finished later. The model calls `wait` like any tool that the application runs. The response has a `stop_reason` of `tool_use` and a block such as:

```json
{ "type": "tool_use", "id": "toolu_02", "name": "wait", "input": { "timeout_seconds": 120 } }
```

`timeout_seconds` is optional. The model sets it to limit this one wait, and the API doesn't act on it. Her dispatcher needs a `wait` branch that does the waiting, applies the limit, and then answers `toolu_02` with an ordinary `tool_result`.